**Exploring an MCP server interactively without a browser**

*I mostly live in the terminal and don't want to open a browser just to click around my server. But firing off one command at a time isn't what I want either. Is there a middle option in the MCP Inspector?*

Yes, the TUI client. TUI means terminal user interface: it is an interactive interface that runs in your terminal, meant for cases where a browser is unavailable or simply unwanted. Start the MCP Inspector with `--tui` followed by the command that launches your Model Context Protocol server:

```bash
npx @modelcontextprotocol/inspector --tui node path/to/server/index.js
```